# Troubleshooting: an Agent Skill doesn't trigger in Claude Code

**Symptom.** You wrote a skill for documentation work, but when you ask Claude Code to "update the README" or "draft release notes", the skill is not used.

**Where to look.** Open the skill's SKILL.md and read the YAML frontmatter, the metadata block for the skill. Confirm that `name` and `description` are both present, since those are the two required fields. The optional fields, `allowed-tools` and the Claude Code addition `model`, deal with tool permissions and model choice. Matching depends on `description`: Claude uses that text to decide whether a skill is relevant to a request, which makes it the most important field.

**Likely cause 1: the description is vague.** A person told "your job is to help with docs" wouldn't know what to do, and Claude is in the same position. An effective description is explicit and answers two questions: what does the skill do, and when should Claude use it?

**Likely cause 2: the wording doesn't match your requests.** The language of the description matters. Add keywords that reflect how you actually phrase what you ask for.

**Fix.** Before:

```yaml
---
name: docs-helper
description: Helps with docs.
---
```

After:

```yaml
---
name: docs-helper
description: Writes and updates README files, release notes and setup guides. Use when asked to update the README, draft release notes or document setup steps.
---
```

The first sentence of the new description states what the skill does. The second states when to use it, in the phrases from the requests that failed to match.

**Limit to watch.** A description can hold at most 1,024 characters, so any keywords you add have to fit within that length.